The brand-style skill in Anthropic's Small Business plugin saves only with approval. Claude first shows what will be stored: Website, Brand colors, Logo, Output preference, and, when the preference is Canva, the Canva brand kit's name and id. It waits for the owner's yes. Claude then updates only those fields in the `## Business context` block, using the exact field names in `smb-onboard/reference/onboard-checklist.md`. The skill says never to touch the other fields and never to overwrite silently.